Event planners using a wedding-coordination assistant sometimes link a vendor's catalog after twenty turns of discussion. The catalog is an MCP server, and the developer currently restarts the chat to attach it.

On the Claude API, the server can join the running conversation. Send two betas together: `inline-tools-2026-09-15`, which defines tools by value in an appended `role: "system"` message, and `mcp-client-2026-09-15` for the MCP connector. The `definition` inside the `tool_addition` block can then be an `mcp_toolset`. Connection details don't move into the message; they stay in `mcp_servers`.

`mcp-client-2026-09-15` is sent in place of `mcp-client-2025-11-20`, which it includes, so the older value can be dropped. It is available on the Claude API and on Claude Models on Google Cloud (Anthropic managed). Expect responses to begin with `mcp_tool_listing` blocks whenever the API fetched a server's tool list.